Claude Managed Agents (CMA) runs both the agent loop and the agent's sandbox on Anthropic's infrastructure, and that hosting is what the word "Managed" in the name refers to. A developer who connects a database such as MongoDB Atlas to a managed agent does not operate the loop or the cloud sandbox. The one piece left for the developer to host is the data path, meaning the code or server that carries the agent's requests to the database.